# How to collect every answer from a multi-turn `claude -p` run

A non-interactive Claude Code run (`claude -p`) can produce more than one answer, because background work can start another turn. How you capture all of them depends on the output format and the Claude Code version.

**With the default `text` output**, no extra step is needed: Claude Code prints the result of each turn. Versions before v2.1.295 printed only the last turn's result.

**With `--output-format json`**, read two fields:

1. `result` holds the text of the last turn only.
2. `earlier_results`, available on Claude Code v2.1.353 or later, is an array of strings with Claude's answers from earlier turns, oldest first. It is present only when Claude answered in an earlier turn.

This command pipes the JSON to jq, which prints the earlier answers followed by the final text:

```bash
claude -p "Run the test suite in the background and report the result" \
  --allowedTools "Bash" \
  --output-format json \
 | jq -r '.earlier_results[]?, .result'
```

**Expect a status line while the run waits.** If stderr is a terminal and five seconds of waiting have passed, Claude Code writes a line to stderr that begins with `Waiting for background work to finish` and names the work. For `json` and `stream-json` output there is an additional condition: the line appears only when stdout isn't a terminal. In the command above stdout goes to jq, so the line can show in your terminal on stderr, and the JSON that jq parses never contains it.